An independent cinema chain is opening a Claude workspace for its showtimes assistant. The to-do list reads: workspace, staff access, a CI identity, a telemetry target, invites for two newcomers, a Developer API key and a monthly usage report. Which items can Terraform own?

The Anthropic Terraform provider's organization resources call the Admin API and cover the first four. `anthropic_workspace` and `anthropic_workspace_member` handle the workspace and its people. `anthropic_service_account` and `anthropic_workspace_service_account` handle service accounts. `anthropic_federation_issuer`, `anthropic_federation_rule` and `anthropic_federation_rule_workspace` handle federation. `anthropic_telemetry_destination` manages an OpenTelemetry destination, and `anthropic_external_key` is there for an encryption key configuration.

The invites, the Developer API key and the usage report belong to the rest of the Admin API, which the chain calls directly, outside Terraform.